**Advisor tool and request count**

The advisor tool (beta) completes its whole exchange inside a single `/v1/messages` request to the Claude API. The executor model's call, the higher-intelligence advisor model's inference pass, the return of the advice and the executor's continued generation all happen with no extra round trips from the application. One exception exists: a turn that pauses mid-call, which the application resumes by sending a follow-up request.